Keeping an always-available on-call agent cheap means avoiding work that runs when nothing is happening. One design does this in four ways: the handoff happens once a week; watching alerts is triggered by events, free while no alert fires and collapsing a storm into a single triage; nothing polls on a fast cycle; and confirming that a fix landed takes three bounded checks, not a loop. These are the cost choices described in `templates/routines.md` of Anthropic's oncall-kit, the GitHub reference implementation for running Claude in an incident channel.